If the view that a user requests shows process steps and decisions, the Lucid plugin for Claude has a skill intended for that case. It can build a new Lucid flowchart or process map, or edit one, for example by inserting steps, reorganizing branches, or working with ownership swimlanes that sort steps by who owns them. The Claude marketplace lists this skill as `lucid-create-flowchart`.